A solutions consultant is preparing to show a client a web page that posts to Zoom chat. In rehearsal she moves sign-in values by hand from one window to another, and one slip breaks the run. She wants a sturdier way before the meeting.

For browser demos, the team-chat skill in the partner-built Zoom plugin (Anthropic's knowledge-work-plugins repository) advises completing OAuth, the authorization flow, end-to-end in the app. The stated reason is to avoid copy/paste mistakes. The sequence it gives is:

```
state verify -> callback -> code exchange -> token store
```

Her demo app should carry out each of those four steps itself. While wiring them up she also needs the right Zoom URLs, which the skill calls easy to mix up: `https://zoom.us/oauth/authorize` for the authorize step and `https://zoom.us/oauth/token` for the token step.